### Special recovery path for customer keys?

*Veteran question: is there a platform-specific recovery flow when a customer's key or bucket fails under EFS, and can I get failures as events instead of email?*

No special flow exists. A customer's failed key or failed bucket under Enterprise Frontier Safeguards (EFS) is recovered the same way as any other failed key or bucket. If the customer holds it, tell them so they can fix the problem in their cloud account.

As for events, on Claude Platform you can subscribe to encryption key events and to customer-owned storage events. They come in addition to the email that Anthropic usually sends your organization, which shouldn't be your only signal.